**I don't set any top-level effort. A system message partway through the session picks the level instead. What happens to that choice when I summarize the history?**

It isn't carried over. In the Claude API's on-demand compaction beta (header `compact-2026-09-04`), a per-message effort level set by a `role: "system"` message inside the summarized range disappears when the `compaction` block replaces that message.

Until a later message sets a level, turns run at the request's top-level `output_config.effort`. You don't set that field, so in your case they run at the model's default effort.

Restoring your level takes one message. Restate the effort in a `role: "system"` message, send it right after your next new `user` turn, and keep it in the history from that point on.